Sofia, an identity engineer at a manufacturer, wants a nightly script that keeps the access groups in her company's Claude organization in step with its departments. The Anthropic TypeScript SDK manages RBAC (role-based access control) groups through the beta resource `client.beta.organization.rbacGroups`.

`create({ ...params })` sends POST /v1/organizations/rbac_groups. `retrieve(rbacGroupID)` sends GET and `update(rbacGroupID, { ...params })` sends POST, both to /v1/organizations/rbac_groups/{rbac_group_id}. All three return `BetaRBACGroup`. `list({ ...params })` sends GET /v1/organizations/rbac_groups and returns the paged `BetaRBACGroupsPageCursor`. `delete(rbacGroupID)` sends DELETE /v1/organizations/rbac_groups/{rbac_group_id} and returns `BetaDeletedRBACGroup`.

```typescript
// client: Anthropic TypeScript SDK client; params: each call's own parameters
const { rbacGroups } = client.beta.organization;

const groups = await rbacGroups.list({ ...params });
const created = await rbacGroups.create({ ...params });
const current = await rbacGroups.retrieve(rbacGroupID);
const updated = await rbacGroups.update(rbacGroupID, { ...params });
const deleted = await rbacGroups.delete(rbacGroupID);
```

Updating a group uses POST, not PUT or PATCH.